**After I hit Allow on Claude's prompt in Slack, will it keep pinging me for every single tool call?**

No. In Claude Tag, personal connectors are the tools you've added to your own claude.ai account, such as email or a calendar, and Claude can use them for a request you make in a Slack channel. Once you've allowed the task, with either **Allow** or **Allow with review**, Claude stops checking in tool by tool. What happens with each tool in the channel thread depends on the permission that tool carries: **Always allow**, **Needs approval**, **Always ask**, or **Blocked**. Some of those let Claude go ahead silently and some keep it away from the tool entirely. Only an **Always ask** that an Owner set for the whole organization produces a prompt before each use.